`claude_tag_writes_not_enabled`, `compliance_configuration_restricted` and `remote_sessions_not_enabled` are three `403` codes in the Claude Tag API (beta, Claude Enterprise organizations only) that describe the organization, not the API key. The first means the organization can only read through this API. The second comes from a restricted compliance configuration or a customer-managed encryption key. The third means the organization isn't enabled to run Claude's sessions in the cloud. For each of them, ask your Anthropic account team what your organization can change.